Browser automation without vision models is possible when Claude reads a web page's accessibility tree, its structured accessibility data, instead of relying on screenshots of the page. That is the method used by Microsoft's Playwright MCP plugin. On its Claude marketplace page, the approach is credited with making automation fast and lightweight and with giving "deterministic, reliable interactions" between Claude and the page.